`unverified` appearing with a plugin's name in `main.log` identifies one reason that a design system doesn't appear in Claude Desktop on third-party (3P). Design systems are brand and style templates for Design and Slides, and organizations distribute them as plugins through a plugin marketplace. To fix this case, edit the marketplace's marketplace.json and add the `sha256` of the plugin's archive. The log file is in the app's logs folder.